`claude_project_created` and `claude_project_deleted` are activities in the Activity Feed of the Claude Compliance API, and they are the records to consult after a project-not-found 404 (`not_found_error`). Reconcile the failing project ID against recent activities of these two types. The feed continues to expose a project's lifecycle events after the project itself is gone.